Will one set of token checks cover every Anthropic product that connects to your authorization server? It won't cover both Claude Managed Agents and Claude Tag. Checks written for the agent-identity JWTs of Managed Agents, known as workload authorization grants and offered in beta by request, turn away tokens that use another format. Claude Tag's tokens are in that group, and accepting them takes the setup described for Claude Tag federated access.